Most of the four hundred staff at a retail head office have never opened a terminal. Their IT manager wants each person to reach Claude on Amazon Bedrock under their own AWS identity, with no command-line tools installed.

In-app AWS sign-in in Claude Desktop on 3P (the third-party inference deployment) has users sign in through IAM Identity Center inside the app. In the **Bedrock credentials** card, the manager enters values like these:

| Field | Example value |
| - | - |
| Credential kind | **Interactive sign-in** |
| AWS region | `us-west-2` |
| AWS SSO start URL | `https://d-xxxxxxxxxx.awsapps.com/start` |
| AWS SSO region | `us-east-1` |
| AWS SSO account ID | `123456789012` |
| AWS SSO role name | `BedrockInference` |

**Bedrock base URL** and **Bedrock service tier** are optional. The bearer token field and the profile, config directory and CLI path fields are hidden for this credential kind.